Sofia has just bought a pet grooming business and inherited its GoHighLevel account. Customers mention "the bot" and "the phone robot", but she has no idea how many automated helpers there are or which of them are talking to people today.

A list comes from `show-ai-agents`, one of the skills in MakeBox's AI Agents for GoHighLevel plugin for Claude. It lists the GoHighLevel AI agents, covering Conversation AI chat and SMS bots, Voice AI phone agents and Agent Studio agents. For each agent it explains in plain words what that agent does and whether it answers customers now.

Those two points are Sofia's two questions. If the list shows a bot she would rather stop, the plugin has a separate skill, `switch-agent-mode`, that switches an agent on, off or to suggestion mode.